Roughly three or four cycles of prompt editing and eval measurement are the most that any one model should receive when a team is searching for a cheaper configuration of a Claude app. Since the wins come in the first two cycles, a fifth or sixth attempt on the same model is unlikely to lower cost further. This ceiling of ~3-4 is the per-model cap on prompt rounds in an eval-driven cost-reduction search.